**Why a server already reads `"connected"` at the start of an Agent SDK query**

An MCP server supplied in code can show `"connected"` in the init message of a Claude Agent SDK query, which is the `system` message with subtype `init` that lists each server's status. The ordering explains it. When a server is passed in `options.mcpServers`, Claude Code holds the init message until it has given that server time to connect, and any such server that succeeded in that time is reported as connected. This delay is called the first-turn connection wait.